**Brand new to Claude here, and I can't work out how to get a file from my computer into the conversation. Where do I click?**

Look at the lower left corner of Claude's chat box and click the "+" button. In the menu that opens, select "Add files or photos." Pick the files you want from your device, then click "Open" to attach them.

Two other routes skip the menu. You can drag files and drop them directly into the chat window. For images, you can also copy the picture and paste it from your clipboard into Claude.